# Design note: setting a webhook TTL policy for an MCP server

**Context.** A server implementing webhook delivery under the MCP Events extension (SEP-3415, created 2026-10-05, status Final) holds state for each subscription: event name, arguments, callback URL, signing secret and the derived `id`. Every subscription has a time to live, and the grants the server hands out determine how durably it must store that state.

**Negotiation.** In `events/subscribe`, the client may send `ttlMs` as a suggested lifetime. The server always replies with `refreshBefore`, which is authoritative: an ISO 8601 timestamp, or `null` for no expiry. The grant should be at most the suggestion, the one exception being a server floor that lifts impractically short requests. `null` must not be returned unless the client asked with `ttlMs: null`. A client holding a finite grant must resubscribe with the same key before it passes, or the subscription expires. The server decides the TTL anew at each refresh.

**Option A: short grants.** Subscriptions remain soft state in memory, and expiry does the cleanup. After a restart, clients reappear at their next refresh. For event types with a durable upstream, the cursor that the client persisted recovers what happened in between. Emit-only event types lose those events.

**Option B: long or no-expiry grants.** Durability and cleanup become the server's job. It must retain each subscription for the whole lifetime it granted, restarts included.

**Decision rule.** The TTL is the resource-control knob. A server unable to carry subscriptions through a restart should stay with Option A, and it can answer a no-expiry request with a finite `refreshBefore`.